Keyboard focus goes to a pane drawn by a Claude Code mod only if nothing else is holding it. That matters when a pane is launched from a button in the band above the prompt, because at the moment of the press the band has the keys. One solution is to hide the band, pause briefly, and then open the pane. Replay Theater, an edit-review plugin in anthropics/claude-code-playground, does this for its Replay button.